Fatima builds a chat notification for her operations team that names the people attached to a request for a higher Claude spending cap. She had planned two separate parsers, one for each person in the record.

One parser covers both in the example response of the Claude API's Get Spend Limit Increase Request endpoint, `GET /v1/organizations/spend_limit_increase_requests/{spend_limit_increase_request_id}`. There, the `actor` and `resolved_by` objects share the same shape:

```json
{
  "deleted": true,
  "email_address": "email_address",
  "name": "name",
  "type": "user_actor",
  "user_id": "user_01WxYzAbCdEfGhJkMnPqRsTu"
}
```

Each has `type` set to `"user_actor"`, along with `email_address`, `name`, `user_id` and `deleted`, which is a boolean rather than a string. Fatima writes a single function that checks `type` for `"user_actor"`, reads `name` and `email_address`, and runs on both `actor` and `resolved_by`.